# How to send several results for one long-running tool call

A `tool_result` normally ends the tool call that it answers. On the Claude API's beta Messages endpoint (`POST /v1/messages`), the block's optional `status` field can keep the call open instead, which suits a custom tool such as a build runner.

**1. Check that the call qualifies.** `status: "running"` works only for a custom tool that the request defines, and only if the model made the call directly. Calls from code execution are excluded. The `tool_use` block's optional `caller` field identifies the invoker: `type: "direct"` means the model itself, whereas `code_execution_20250825` and `code_execution_20260120` are caller types that carry a `tool_id`.

**2. Declare the wait tool.** A request that uses `running` must declare the `wait_20261101` tool.

**3. Send an interim result.** Only `type` and `tool_use_id` are required in a `tool_result`; here the optional `status` and `content` are added.

```json
{"role": "user", "content": [
  {"type": "tool_result", "tool_use_id": "build_42",
   "status": "running", "content": "Compiling, 3 of 8 targets done"}
]}
```

The call stays open, so later `user` messages can send further results for it.

**4. Close the call.** Either `completed` or `failed` ends it.

```json
{"role": "user", "content": [
  {"type": "tool_result", "tool_use_id": "build_42",
   "status": "failed", "content": "Target 6 did not link"}
]}
```

`failed` has the same meaning as `is_error: true`, and a block cannot contain both `status` and `is_error`. An interim result must not omit `status`: without it, the call ends as `failed` when `is_error` is true and as `completed` in every other case.